**Q: We're planning our long-term Claude Code setup, and I'd like to choose which model Claude consults through the advisor tool. What controls that?**

The setting is `advisorModel`. It picks which model answers when Claude asks the advisor tool in Claude Code. Its scope is `Any file`, so it can go in user settings (`~/.claude/settings.json`), project settings (`.claude/settings.json`), local settings (`.claude/settings.local.json`), or the managed settings your organization deploys.

A long-term setup shouldn't depend on it, though. The advisor is deprecated and turns off starting in January 2027, so a workflow that relies on `advisorModel` has that date as its limit.